Server errors is a category of Claude Code runtime errors. It includes `API Error: 500 Internal server error`, `API Error: Repeated 529 Overloaded errors` and `API Error: No response from API`. The two high-load notices, `Opus is experiencing high load` and `Fable is experiencing high load`, belong to it as well, and so does `Agent terminated early due to an API error`. Recovery guidance for each of these is filed under that category in the Claude Code error reference.